**Which Claude Code version added fuzzy matching for slash commands? I've seen 0.2.21 in one place and 0.2.26 in another, so one of them must be wrong.**

Neither is wrong, because both versions listed it. Claude Code 0.2.21 added fuzzy matching for `/commands`, and version 0.2.26 listed fuzzy matching for slash commands as well. Both releases are dated April 2, 2025.

Slash commands are the commands you type with a leading `/`. Fuzzy matching means that approximate input can match a command, not only its exact text. In 0.2.21 this was the only listed change. In 0.2.26 it came alongside the new `/approved-tools` command for managing tool permissions and a word-level diff display for improved code readability.